Verification is the last step after spiffe-helper is writing the JWT-SVID (identity token) and the federation environment variables are set on an Idira Secure Workload Access (SWA) workload. Send a small request from the workload's own host or pod, here with the Anthropic Python SDK:

```python
client = anthropic.Anthropic()
message = client.messages.create(
    model="claude-opus-5-6",
    max_tokens=1024,
    messages=[{"role": "user", "content": "Hello, Claude"}],
)
print(next(block.text for block in message.content if block.type == "text"))
```

Printed text from Claude is half of the evidence that Workload Identity Federation works. The other half is a successful exchange in the Claude Console, shown on the **Authentication events** tab.